`--max-idle 0` and `--max-concurrent-calls -1` each switch off a limit of the `ant` CLI worker for self-hosted Claude Managed Agents (beta), and the two "off" values differ. The first removes the idle timeout, which is otherwise `60s`. The second removes the cap on tool calls that a session runs at the same time, which is otherwise `1`.

```bash
ant beta:worker run --max-idle 0 --max-concurrent-calls -1
```

An `ant beta:worker poll` process that has an `--on-work` script ignores both flags.